A professor who supervises a consumer protection clinic has one fear about AI research help. If the legal database comes back nearly empty, will the assistant quietly pad the list with case names from memory?

The research-start skill in the legal-clinic plugin of Anthropic's claude-for-legal repository forbids that under a rule called "No silent supplement." The rule applies when a query to a configured research tool (Westlaw, CourtListener) returns few or no results for a specific rule or case. Claude is then told to say so and stop. It must not manufacture citations from web search or model knowledge to fill the thin result set without asking first.

The reason lies in the skill's design. It produces leads, not authoritative citations, and students run the citations down themselves. Whether lower-confidence sources are acceptable is the supervising attorney's decision.